**Do I need the newest model to get schema-conforming JSON?**

*We're pinned to `claude-sonnet-4-6`. Upgrade required?*

No, `claude-sonnet-4-6` supports structured outputs. The supported model IDs, by family:

* **Fable:** `claude-fable-5-2`, `claude-fable-5-1`, `claude-fable-5`
* **Mythos:** `claude-mythos-5-2`, `claude-mythos-5-1`, `claude-mythos-5`, `claude-mythos-preview`
* **Opus:** `claude-opus-5-6`, `claude-opus-5-5`, `claude-opus-5`, `claude-opus-4-8`, `claude-opus-4-7`, `claude-opus-4-6`, `claude-opus-4-5-20251101`
* **Sonnet:** `claude-sonnet-5-6`, `claude-sonnet-5-5`, `claude-sonnet-5`, `claude-sonnet-4-6`
* **Haiku:** `claude-haiku-5-5`, `claude-haiku-4-5-20251001`

Being supported doesn't mean that every model follows identical schema rules. Some rules and limits differ on Claude 5.5 and earlier models, so review those differences for the model you're pinned to.